**An `action` parameter in place of several tools**

An `action` parameter lets one Claude API tool cover a group of related operations. Separate `create_pr`, `review_pr` and `merge_pr` tools can become a single tool whose input names the operation, for example:

```json
"input_schema": {
  "type": "object",
  "properties": {
    "action": {
      "type": "string",
      "enum": ["create", "review", "merge"],
      "description": "The pull request operation to perform"
    }
  },
  "required": ["action"]
}
```

Fewer, more capable tools cut selection ambiguity and give models such as `claude-opus-5-6` a tool surface that is easier to navigate.